A `command` source and a `headersHelper` each keep Claude Code from handling a plugin dependency for the user. Claude Code never installs a dependency with a `command` source itself, and it never runs the `headersHelper` that a dependency's marketplace entry sets. For either kind of dependency, users install it on their own first and only then install the plugin that depends on it.